Which replacement session to create depends on why the Messages API refused async tools during a running Claude Managed Agents (beta) session. A refusal for the thread's model leaves two choices: a supported model, or no async tools. A refusal for the organization calls for a session without async tools. Either way, the old session's agent should be interrupted first so that its open scripts end. The refusal reaches the session's stream as `model_request_failed_error`, a type shared with other model requests that fail.